Every morning a documentation lead pastes the same paragraph into Claude Code, telling Claude which role to take, what tone to use and how to format replies. She wants that to persist.

An output style does this: it is a saved set of instructions that changes Claude's role, tone and output format. Claude Code has built-in styles such as Explanatory and Learning, and she can write a custom one. The `outputStyle` setting selects a style by name as a string:

```json
{
  "outputStyle": "Learning"
}
```

To use her own style, she puts its name in place of `Learning`. The key can go in any settings file: user (`~/.claude/settings.json`), project (`.claude/settings.json`), local (`.claude/settings.local.json`) or managed. It is unset by default, in which case Claude Code uses the default style.